Running an agent in fast mode on Claude Managed Agents, which is in beta, takes two steps. First, pick a model that supports fast mode on Managed Agents, for example `claude-opus-5-5`. Second, pass the agent's `model` as an object rather than an ID string, and include the `speed` field, giving `{"id": "claude-opus-5-5", "speed": "fast"}`. Fast mode is billed at premium pricing, so the cost belongs in the decision to set `speed` this way.